An engineering lead at a small logistics firm pays for model calls out of his own team's budget. He has asked Claude to measure the team's multi-agent dispatch assistant, and he worries that test conversations will start running before he knows what they are.

The skill in Anthropic's single-agent-loop-kit handles this in its baseline step, which scores the system as it is today. It tells Claude to ask before spending anything, and the first ask covers the probe, a tiny trial run of two tasks that comes before the full baseline. Claude names which eval it will use and which two tasks it will probe, and it asks for a yes to those few conversations. The lead therefore approves the smallest run first. The full baseline gets its own separate yes later, once the probe has produced measured token counts.